**Putting a ceiling on a long-running agent's spend**

An agent left to work through a large refactoring task can issue many model requests. Since August 7, 2026, Claude Managed Agents has offered a hard spending limit per session, computed at public list rates. The amount is in cents: "500" allows $5, not $500. Once spend reaches the limit, new model requests stop, and the session stays paused with stop reason `budget_reached` until the limit is changed or removed. This limit is the session budget.